**Who can assume the EFS transcripts and review roles?**

*The trust policy's principal is `arn:aws:iam::804820989669:root`. Doesn't that mean anything in that account can get in?*

No, the conditions narrow it. In the Enterprise Frontier Safeguards (EFS) CloudFormation template for a customer-held Amazon S3 bucket, the transcripts role admits only Anthropic roles in AWS account 804820989669 whose names match `anthropic-storage-broker-*`. The review role admits only those matching `anthropic-review-broker-*`.

Both trust policies further demand Anthropic's AWS organization ID (`aws:PrincipalOrgID`), the correct external ID (`sts:ExternalId`), and a source identity from the role's allowed list (`sts:SourceIdentity`, the label naming the session's purpose). Roles under an IAM path are excluded. These are the review role's ARN conditions:

```yaml
ArnLike: {"aws:PrincipalArn": "arn:aws:iam::804820989669:role/anthropic-review-broker-*"}
ArnNotLike: {"aws:PrincipalArn": "arn:aws:iam::804820989669:role/*/*"}
```